The skill-creator skill in Anthropic's financial-services repository limits what goes into a skill, the package of instructions and resources that extends Claude. Only essential files that directly support the skill's functionality belong there. It names README.md, INSTALLATION_GUIDE.md, QUICK_REFERENCE.md and CHANGELOG.md as examples of extraneous files not to create. The reasoning is that a skill should hold only the information an AI agent needs to do the job at hand. Context about how the skill was created, setup and testing procedures, and user-facing documentation are left out, since extra documentation files add clutter and confusion.